**Zoom Probe SDK: is there just one diagnostic call for audio, video and network?**

No. The Zoom Probe SDK keeps two kinds of diagnostics explicitly apart. The targeted checks are `diagnoseAudio` and `diagnoseVideo`. The comprehensive network probe is a separate method, `startToDiagnose`. The partner-built Zoom plugin for Claude, in the anthropics/knowledge-work-plugins repository, confirmed this separation when it validated its Probe SDK skill against the `zoom/probesdk-web` sample, and its notes list it among the confirmed architecture patterns. When you want a focused audio or video check, look to the first two methods, and when you want the broad network probe, look to `startToDiagnose`.